PatentCore, the patent collection among the six Cores of the Amass Connector for Claude, is in Preview. The connector's listing says it holds 16M+ life science patents. It supports full-text search and includes CPC/IPC classifications, patent families, assignees, inventors and chemical compounds for those patents.